**Being able to open a project does not mean it is covered**

In a Claude Enterprise organization with HIPAA compliance activated, members might have access to projects in more than one product. Access is not the test for coverage under Anthropic's Business Associate Agreement (BAA), and projects belonging to products other than chat fall outside it. The only kind covered as an Eligible Service, under BAA versions accepted after 12/2/25, is Projects (in chat).